**Conversation: "the batch passed, so are we safe?"**

Two engineers discuss a nightly job that replays multi-turn Claude Fable 5.2 conversations through the Message Batches API. Their harness trims old tool results. Preserved thinking, the check that binds each `thinking` block to the history before it, treats that as an edit.

**Ines:** Every item succeeded. The trimming must be harmless.

**Tomas:** Did you set the behavior field, the one that takes `drop_block` or `error`?

**Ines:** It's unset.

**Tomas:** Then success shows nothing. With the field unset, the Message Batches API never fails an item on this check. It drops the failing blocks, or on some models can let them through, and it sends no diagnosis header. Set `"error"` explicitly if you want those items to fail.

**Ines:** Would ordinary requests have caught it?

**Tomas:** On this model, yes. Enforcement is the default on Claude Fable 5.2, Claude Mythos 5.2, the 5.6 models and, on the Claude API, Vertex and Foundry, Claude Mythos 5.1. There, even a request with only the header gets the 400. On other models an unset field can mean no 400 and no dropped blocks.

**Ines:** Then I'll add `"error"` to the shared request builder.

**Tomas:** Put it on the replayed test requests only. The field opts in one request at a time, so production can stay untouched. In production code it enforces every request that carries it, and all the conversations that break today begin failing or losing reasoning together. Fix the trimming first.